**The `content` array with an uploaded document**

The `content` array of a user message in `client.messages.create` can hold a reference to a file stored with the Claude Files API beside ordinary text. For a PDF, the Anthropic Ruby SDK uses a `document` block whose source has `type: "file"` and the ID returned by `client.files.upload`:

```ruby
message = client.messages.create(
  model: :"claude-opus-5-6",
  max_tokens: 16000,
  messages: [{
    role: "user",
    content: [
      { type: "document", source: { type: "file", file_id: file.id } },
      { type: "text", text: "Summarize this document." }
    ]
  }]
)
```

`client.files` needs SDK 1.64.0 or later; no beta header is involved.